**I've read that Tome compared Claude with other models and found it less prone to inventing details. Did they really say that?**

They did. Ves Stoyanov, Head of AI at Tome, said in Anthropic's case study that when Tome compared Claude to other models for generating sales strategies, "Claude consistently delivered better results." On invented details, Stoyanov said: "It was better at citing specific information from the source documents instead of making things up." Stoyanov also said that Claude could handle a larger volume of input data through its longer context window. These are Tome's own findings for its sales use case, and the case study names neither the Claude version nor the other models in the comparison.